Something set up months ago is tied to an event in Amara's Claude sessions, and she no longer knows which file defines it. As the DevOps engineer on her team, she wants an overview inside VS Code before changing anything.

The **Hooks** entry in the Claude Code VS Code extension gives her that view. It sits in the command menu, which opens when she types `/` in the prompt box, and it requires extension v2.1.269 or later. The entry shows the session's hooks by event. Amara can add, edit or remove hooks that are saved in her user, project and local settings files.

If the hook she is tracking comes from another source, such as her organization's managed settings or a plugin, the **Hooks** entry can't edit it.